**When do priorities for an MCP release get decided, and when do reviews start?**

Two early milestones in SEP-3398, the Model Context Protocol process proposal accepted on 2026-10-14, answer this. Planning begins 8 months before the specification release. At that point a roadmap is proposed, and feedback is gathered from maintainers and Working Groups. Core Maintainer review opens 6 months before release, which is when priorities are published and scheduled reviews of SEPs, the proposals for changing MCP, begin. For a September release, planning therefore starts around late January and review opens around late March. Those month offsets are planning targets, and the published release calendar gives the exact dates.